Sixty days is the look-back window for news in this earnings preview: 3-5 material items are listed, each paired with a one-line assessment of its impact and credited to Kensho. The same 3-5 count applies to two neighboring lists, one of forward-looking themes capped at 1-2 sentences each and one of metrics described with specific numbers. Their headings are Recent News & Developments, Themes to Watch and Key Metrics Beyond Headline EPS, all on page 2 of the report template for the S&P Global earnings-preview-beta skill.